**MDM delivery**

MDM delivery of configuration for Claude Desktop on 3P (a third-party provider) works without api.anthropic.com for getting the configuration and without an Anthropic account for sign-in. Other features can still use that host. Groups that need different settings need separate profiles, and each change means pushing an updated profile. If another team runs the MDM, agree with them on how quickly they can deploy one.